A library's book-recommendation kiosk runs on Java. Its first version glues JSON strings together by hand, posts them to the Claude API, and picks the reply apart with a parser. The maintainer wants typed objects on both ends.

The Anthropic Java SDK follows one pattern for sending requests. The caller builds an instance of a `Params` class and hands it to the matching client method, and the SDK deserializes the response into an instance of a Java class. For a message, the input is `MessageCreateParams` and the output is `Message`:

```java
AnthropicClient client = AnthropicOkHttpClient.builder()
    .fromEnv()
    .build();

MessageCreateParams params = MessageCreateParams.builder()
    .maxTokens(1024L)
    .addUserMessage("Suggest three novels about the sea")
    .model(Model.CLAUDE_OPUS_5_6)
    .build();

Message message = client.messages().create(params);
```

The kiosk's string assembly and its hand-written parser are both replaced by the call to `client.messages().create(...)`.